Roughly 80% of civil litigants go to court with no attorney, according to Anthropic's "Claude for the legal industry" announcement. One of Claude's public service MCP connectors, which tie Claude to external tools, is aimed at that group: across all 50 states it calculates deadlines, gives next-step guidance, and handles case intake with awareness of jurisdiction. That connector is Courtroom5. Sonja Ebron, the company's co-founder and CEO, argued that most people learn of their legal rights too late to use them, and that Claude can now reach them while they are scared and looking for answers.